**Where did the 200-unit minimum come from?**

Asked whether two mugs can share an order, a sample shop agent built on `claude-opus-5-6` reasons, "Both come from SUP-2, with a 200-unit minimum." Yet in that turn it fetched only the MUG-9 record, which names the supplier and says nothing about order size. The figure dates from the previous question, when the agent looked up SUP-2. This illustrative Claude API exchange shows a repeat lookup being skipped, and the reason is that old tool results are kept in the `messages` history.